**Claude marked up our vendor contract and I like the edits, but now I have to sell them to the vendor. Can it help with that part too?**

Yes. Continue the same conversation and ask Claude to turn the marked-up contract into an approach for your negotiation. One practical form is an email to the vendor that stays collaborative while being clear about what you require. A follow-up prompt like this works:

```
Based on the edits, create a negotiation email that's collaborative but clear about our requirements. Prioritize the edits by what matters most, explain why we need each change, and suggest compromise language where we have flexibility.
```

The prompt asks Claude for three things: a ranking of the edits, a reason for each, and fallback wording where you can bend.